**Onboarding letter to a new triage analyst**

Welcome to the rota. Part of your shift involves Safety Notices, the messages that Anthropic sends under Enterprise Frontier Safeguards (beta) about our Safety Cases (its requests that we investigate particular messages) or about us as an organization.

Don't treat the bucket as the full list. Only some notices are written as files, while the Safety Cases API lists all of them, so the API is where you confirm that nothing was missed. A notice that does exist as a file is at `review-notices/<id>.json` on Amazon S3, where the ID begins with `rvn_`. Anthropic never changes such a file, so one reading of it is enough.

Read three fields in this order:

1. **`case_ids`** gives the scope. IDs in the list tie the notice to those cases. An empty list is meaningful: the notice concerns the organization as a whole.
2. **`kind.type`** gives the action. For `response_requested`, a reviewer writes the response file for the case. For `question`, we contact our Anthropic account team. The remaining kind is `warning`.
3. **`respond_by`** is the time by which Anthropic asks for an answer, or `null`. Record it separately from the case deadline. A case must still be answered within its 7 calendar days, whatever date a notice shows.

The `message` field carries the wording of the request, warning or question in 2,000 characters at most. It never quotes a Transcript, the copy of a prompt and Claude's response that reviewers read, so you won't meet that content in a notice.